**`shadow-sm`, `shadow-md`, and `shadow-lg` for MCP Apps in Claude**

`shadow-sm`, `shadow-md`, and `shadow-lg` are shadow tokens, CSS custom properties that the host client gives to MCP Apps, the interactive interfaces that appear in Claude's conversational flow. Each token combines two shadows separated by a comma:

| Token | Value |
| :- | :- |
| `shadow-sm` | `0 1px 3px 0 rgba(0, 0, 0, 0.1), 0 1px 2px -1px rgba(0, 0, 0, 0.1)` |
| `shadow-md` | `0 4px 6px -1px rgba(0, 0, 0, 0.1), 0 2px 4px -2px rgba(0, 0, 0, 0.1)` |
| `shadow-lg` | `0 10px 15px -3px rgba(0, 0, 0, 0.1), 0 4px 6px -4px rgba(0, 0, 0, 0.1)` |

Every layer uses black at an alpha of 0.1.